# Decision guide: where an MCP App's fonts and colors should come from

An MCP App is a widget that Claude renders in a sandboxed iframe. Its fonts and colors can come from the host, from the widget's own bundle or from an outside origin, and the right choice depends on the need. The helpers named below are exported by `@modelcontextprotocol/ext-apps`.

**You want Claude's own typeface.** Call `applyHostFonts` with the host context's `styles.css.fonts`, which holds the `@font-face` rules for Anthropic Sans. The files load only when the UI resource's Content Security Policy allowlist, `_meta.ui.csp`, contains `resourceDomains: ["https://assets.claude.ai"]`.

**You need a third-party typeface.** Ship it inside the widget's bundle in preference to pointing at a public CDN. A CDN would have to be listed in `resourceDomains`, and that setting extends each listed origin to `script-src` and `style-src` as well. Listing the CDN therefore lets it deliver executable code, a permission meant only for origins you trust.

**You want colors that match the conversation in both modes.** Use the host's variables: once `applyHostStyleVariables` has written them to `:root`, a declaration such as `color: var(--color-text-primary)` works as written. Separate `[data-theme]` rules aren't required for these colors. Claude's values are built on CSS `light-dark()`, and they pick the correct variant after `applyDocumentTheme` sets the root `color-scheme`.

**The widget may also be rendered outside a host.** Put a fallback after the variable name, as in `var(--border-radius-md, 8px)` or `var(--font-sans, system-ui, sans-serif)`, so that the widget remains readable when no variables arrive.